An analyst signs in to Claude Desktop with her work account on an office computer. Later she tries to switch to a Claude API key for a side experiment and finds the option unavailable. The Console sign-in and the third-party setup that was configured on that computer are unavailable as well.

Her organization uses the setting that blocks other accounts on a computer, and Claude Desktop v4.23118.0 (2026-11-05) widened what it covers. Once a member of the organization has signed in on the computer, three more things are unavailable: the Claude API key, Console sign-in, and the computer's own third-party setup. They stay unavailable while the block lasts, so what she sees is her organization's setting at work and not a fault in the app.